A code-review bot works through a large repository over many turns, yet its dashboard reports surprisingly little input. The developer charted a single number and suspects a counting bug.

In a Claude Managed Agents session (beta on the Claude API and Claude Platform on AWS), the `usage` object reports cached tokens separately:

```json
{
  "input_tokens": 5000,
  "output_tokens": 3200,
  "cache_read_input_tokens": 20000,
  "cache_creation": {
    "ephemeral_5m_input_tokens": 2000,
    "ephemeral_1h_input_tokens": 0
  }
}
```

`input_tokens` covers only uncached input, across all model calls in the session. `output_tokens` is total output across those same calls. Tokens read from the prompt cache appear in `cache_read_input_tokens`. Tokens spent creating cache entries appear under `cache_creation`, split by cache lifetime into `ephemeral_5m_input_tokens` and `ephemeral_1h_input_tokens`.

In this excerpt, a chart of `input_tokens` alone shows 5000 and misses the 20000 tokens read from cache. The dashboard should plot the cache fields too.